Anthropic's financial services guide to building autonomous AI agents says that regulatory requirements grow more intricate every year and that manual compliance processes can't keep up. The guide counts more than the direct cost of fines: it says compliance teams spend most of their time on repetitive checks instead of catching sophisticated threats. It also holds that, as regulations evolve, adding more people to the problem becomes unsustainable.